**Resolving "Couldn't load Slack scopes" and "Couldn't load Claude's access" in Claude Tag**

"Couldn't load Slack scopes" and "Couldn't load Claude's access" are Claude Tag admin errors at `claude.ai/admin-settings/claude-tag`, both caused by a failed request to Claude's backend. Work through these steps:

1. Reload the page or select **Retry**. Usually the page's settings or the tab's list then render.
2. If the banner persists across reloads, check `status.anthropic.com` for an active incident and try again in a few minutes.
3. If it continues with no incident posted, contact Anthropic support at `support.claude.com` with the time it occurred.